**Q: Only a few of my Python calls to Claude need quicker output. Can I enable fast mode for those alone?**

Yes. In the Messages API the opt-in lives on each request, so add `speed="fast"` only where you want it. With the Anthropic Python SDK and Claude Opus 5.5:

```python
client = anthropic.Anthropic()

response = client.messages.create(
    model="claude-opus-5-5",
    max_tokens=4096,
    speed="fast",
    messages=[
        {"role": "user", "content": "Write unit tests for a date parsing function"}
    ],
)

for block in response.content:
    if block.type == "text":
        print(block.text)
```

Before swapping in another model, check two things: that it has fast mode on your platform, and whether it is one of the models that also need the `fast-mode-2026-02-01` beta header. Fast mode uses premium pricing. Microsoft Foundry is the exception to this pattern: there you leave out `speed` and call a deployment of a `-fast` model ID.